**One `image` line in my rendered Claude Enterprise MCP tunnel manifests has a digest I don't recognize from verification. We use a forward proxy. Is that wrong?**

Not if you built that image yourself. An image that you built on top of a verified one for a forward proxy carries your own digest. Every other `image` must show a digest that you verified.

Do this check before you install. In the directory that holds `values.yaml`, render the Helm chart with the chart version and digest that you verified:

```bash
helm template mcp-tunnel \
  oci://us-docker.pkg.dev/anthropic-public-registry/charts/tunnel:<chart-version>@<chart-digest> \
  -n mcp-tunnel \
  -f values.yaml > rendered.yaml
```

Then review `rendered.yaml` and compare each `image` digest with your verified ones.